The `video-sdk/linux` skill in the partner-built Zoom plugin for Claude sets out a four-step path for people new to the Zoom Video SDK. First is the SDK Architecture Pattern, a universal 3-step pattern for any feature. Second is the Session Join Pattern, with complete working code to join a session. Third is Raw Data vs Canvas, and fourth is Raw Video Capture, on capturing and processing YUV420 frames. Among its references, the skill also points to Singleton Hierarchy, a 5-level SDK navigation map.